Marisol runs operations for a small travel agency, and her developer has built an agent that sorts incoming mail and answers routine messages. Today it starts a fresh container for every email, but mail arrives all day and the work never really finishes.

The Claude Agent SDK's long-running session pattern fits this job. Instead of creating and destroying a container per task, the team keeps persistent container instances running to serve ongoing work, and one container often hosts several SDK processes.

This pattern is best for agents that take autonomous action, serve content, or handle high-volume message streams. An email agent that triages and responds to incoming mail is one typical workload. Others are a site builder that hosts a per-user editable site through container ports, and a chat bot that handles continuous traffic from a platform like Slack.